**Idle events after an interrupt**

*Sent `user.interrupt` to a Managed Agents session with workflow runs. Which idle counts as done?*

Count only a `session.status_idle` that comes after your next `user.message` or `user.define_outcome`. Ignore any idle between the interrupt and that event when you decide whether the work has finished.

The reason lies in the completion rule for Claude Managed Agents (beta). A workflow run is the background execution of an agent-written program that runs many agents. The work is done once every run you saw created has its `workflow_run.status_ended` and an idle with `stop_reason` `end_turn` follows that your own request didn't cause. An interrupt is such a request. It stops the agent's turn and ends no run, so the idle it produces tells you nothing about completion.